**Besides picking a model, what changes my Claude Platform bill? I've heard about batches and about a US option.**

Those two move the price in opposite directions. Batch processing, which handles large volumes of requests asynchronously, saves 50% according to Anthropic.

US-only inference adds a premium. It is available for workloads that need to run in the US, and it is charged at 1.1x pricing for input and output tokens. As an illustration, Claude Sonnet 5.5's standard input rate of $2 per million tokens would come to $2.20 per million tokens at that multiplier.